Workspace rules in Claude Tag read-only mode apply to Slack workspaces and Enterprise Grids. Two manual actions are refused: adding a workspace of a connected Grid by hand, and disconnecting a workspace or Grid in claude.ai. An organization owner can still make a new connection to a workspace or Grid. A Grid workspace also continues to be set up automatically the first time someone uses Claude in it. These rules accompany the Claude Tag API, a beta offered to Claude Enterprise organizations only.